Each Monday a robotics team in San Diego wants a digest of new papers and changes to a vendor's manual. Its developer knows the two sites and the team's time zone, and needs to know where those go in the agent's JSON.

With Claude Managed Agents, both go on the `web_search` entry inside the `configs` array of the prebuilt toolset, `agent_toolset_20260401`:

```json
{
  "type": "agent_toolset_20260401",
  "default_config": { "permission_policy": { "type": "auto" } },
  "configs": [
    {
      "type": "web_search",
      "name": "web_search",
      "enabled": true,
      "allowed_domains": ["docs.example.com", "arxiv.org"],
      "user_location": { "type": "approximate", "country": "US", "timezone": "America/Los_Angeles" }
    }
  ]
}
```

`allowed_domains` names the only hosts the search tool can reach, and results from elsewhere are silently omitted. `user_location` takes `"type": "approximate"` plus at least one optional field; here those are a two-letter uppercase country code and an IANA time zone. This entry leaves `web_fetch` untouched, since that tool has its own list.